**Q: Asana's AI Teammates run on Claude, right?**

Yes, according to Asana's listing on the Claude Marketplace. AI Teammates are the AI agents that Asana offers, and the listing states that Claude powers them. The purpose it gives is that agents can reason through multi-step work inside a team's workflows. Asana's own entry in the marketplace carries the label "Powered by Claude," and the AI Teammates are the feature that the listing's description explicitly ties to Claude.